**Someone on my team is already a developer in our Claude workspace and now leads it. Remove and re-add her with the new role?**

Skip that and update the membership in place through the Admin API. In the Anthropic Python SDK:

```python
import anthropic

client = anthropic.Anthropic()

member = client.organization.workspaces.members.update(
    "user_01WxYzAbCdEfGhJkMnPqRsTu",
    workspace_id="wrkspc_01JwQvzr7rXLA5AGx3HKfFUJ",
    workspace_role="workspace_admin",
)
print(member.user_id, member.workspace_role)
```

Watch the argument order if you copied code from `members.add`. There the workspace ID is positional; in `members.update` the user ID leads and the workspace goes in `workspace_id`. The call needs Admin API credentials, such as an access token with the `org:admin` scope.